While reviewing a pull request for a used-book marketplace, a tech lead notices an inconsistency. A `curl` script that sets up a recurring repricing agent sends one more header than she expected, while the Python version of the same setup never mentions it. She wonders which one is wrong.

Both are right. Scheduled deployments in Claude Managed Agents, which run an agent on a recurring cron schedule, require the `managed-agents-2026-04-01` beta header. A raw HTTP request has to carry it explicitly:

```
anthropic-beta: managed-agents-2026-04-01
```

The Python code can leave it out because the SDK sets the header automatically for two groups of calls: `client.beta.deployments.*` and `client.beta.deployment_runs.*`. So a call such as `client.beta.deployments.create(...)` needs no manual header, whereas the script must keep its `-H "anthropic-beta: managed-agents-2026-04-01"` line.